A release engineer is setting up an agent to repair failing builds. It needs to fetch code and download dependencies, and he sees no reason for it to reach anything else on the network.

Claude Managed Agents lets him limit each environment to a list of allowed hosts, and requests to any other host are blocked. Anthropic's own example matches his case: for an agent that fixes broken builds, the list might be just the git host and the package registry.

Where he sets the limit depends on the hosting arrangement. Customers who host the sandbox (the place where the agent's code runs) themselves set the same limits in their own firewall. Anthropic counts limited network access among four security principles, on the reasoning that an unattended agent needs its limits built into the system.